**Q: What have Thomson Reuters' customers said about CoCounsel?**

Anthropic's case study on Thomson Reuters quotes customers of CoCounsel, the company's AI platform for legal and tax professionals, which Claude helps power. Greg Siskind, Founder of Siskind Susser PC, described it as "Outstanding... It's like having an associate lawyer ready to take on an endless number of delegated tasks and deliver it all in minutes." Colin Calvert, Partner at Fisher Phillips, said that "CoCounsel will become a foundational tool for our firm," and added that its efficiency frees more of his time for higher-level, more strategic work.